API spans are the innermost level of an OpenTelemetry trace that joins an application to the Claude API. With the Anthropic TypeScript SDK, the join happens when the SDK call is made from inside one of the application's spans. That application span contains the SDK span, and the SDK span contains the API span. A context manager, registered with `context.setGlobalContextManager(new AsyncLocalStorageContextManager())`, is what lets the SDK span nest under the application's span.